For two weeks, a nursing student named Omar quizzed himself aloud with Claude on his Android phone and let Anthropic have the audio. Then he decided he was done contributing, flipped the switch off, and assumed that the earlier audio had gone with it.

It hadn't. In Claude for iOS and Android, turning off Allow us to use your voice data under Settings > Privacy stops new voice mode and dictation recordings from being shared. It doesn't delete recordings already shared. To remove those, Omar must tap "Delete shared recordings," which deletes every recording he has shared. If he does nothing, Anthropic keeps each shared recording for 30 days and then removes access and deletes it. Voice recording sharing is available on Free, Pro, Max, and Ultra plans.